**Is an ordinary export needed, or does Claude Platform expose attestation history through an API?**

*Total beginner question. Our admins record attestations on the Security posture page. Is there a programmatic record of those changes, and what credentials would I ask for?*

Yes, there is one. The Compliance API has an Activity Feed, and changes to attestations on the Security posture page show up in it as activities. You can read them from your own code or ingest them into a security information and event management (SIEM) system.

Ask for a Compliance Access Key that covers the organization in question. The key needs one of two scopes: `read:compliance_activities` or `read:org_audit`. Either one works. The Compliance API also has to be enabled, because changes made while it is off are never added to the feed later.